Uploads and attachments in QuickBooks Online are covered by four tools in one Claude marketplace plugin. Two of them have names ending in "upload": `create_attachment_upload` and `create_payload_upload`. The other two end in "attachment": `get_attachment` and `delete_attachment`. The plugin that provides them is Meridian Connector for QuickBooks, which lets users make changes to QuickBooks Online from within Claude.